Sometimes the useful question about Claude Code spending is which API key incurred it, not which person. The query stays almost the same as the per-user one: the product filter remains, and only the grouping changes from `actor` to `api_key_id`. Both forms go to the cost endpoint of the Usage and Cost Analytics API, which is in beta.

```text
Per user:    products[]=claude_code&group_by[]=actor
Per API key: products[]=claude_code&group_by[]=api_key_id
```